The `ncr-writeup` skill in Anthropic's Claude for Manufacturing plugin checks the part label on a prior nonconformance report (NCR) before counting it as same-part history. The prior NCR does not count if the dataset's `ncrs` tab flags it `ncr_part_differs` or `ncr_dated_before_wo`, or if the ERP holds a different part for the work order that the NCR cites. In those cases Claude is told to list it as unreliable, show both parts, and say what it would take to settle the question.